**Q: Whatever custom-connector sets up syncs nightly, yes?**

No. In the Claude for Manufacturing `custom-connector` skill, data freshness depends on the tier of the seven-tier access ladder that the system lands on. At Tiers 1 to 3 (vendor MCP, community MCP, scoped API wrapper) the data is live and nothing is scheduled. A stated cadence applies only at Tiers 4 to 7 (read-only database view, Zapier bridge, screen automation, scheduled export contract). The skill gives Claude a direct instruction on this: "Never promise a nightly sync a live connector does not do."